Backreferences (`\1`, `\2`), lookahead and lookbehind assertions (`(?=...)`, `(?!...)`), word boundaries (`\b`, `\B`), and complex `{n,m}` quantifiers with large ranges are unsupported in the `pattern` keyword of Claude structured outputs. The limitation holds for JSON outputs and for tools with `strict: true`, and some rules differ on Claude 5.5 and earlier models. The regex below uses a backreference to match a repeated word, so it isn't supported:

```json
{ "type": "string", "pattern": "^(\\w+) \\1$" }
```